**Why a Claude API monthly spend limit grows**

An organization using the Claude API has a limit on what it can spend each month, and that limit increases over the course of its progression through Anthropic's tiers. The setting responsible is the organization's usage tier. This is the same tier on which the rate limit depends, so a developer who is looking into either the monthly spend limit or the rate limit ends up checking the usage tier.